`-32001 Invalid access token, does not contain scopes:[...]` is a family of Zoom MCP errors described in the zoom-mcp runbook of the partner-built Zoom plugin for Claude. The brackets name the OAuth scope that is likely missing from the token, such as `meeting:read:search`, `meeting:read:assets`, `cloud_recording:read:list_user_recordings` or `cloud_recording:read:content`. The fix is to add the named scope. For the two meeting scopes, the runbook also says to mint a new user token.